Every spring, Tomasz registers his pottery stall for a string of craft fairs, and each organizer sends a different PDF application. He retypes the same business name, stall size and product description into field after field.

Filling PDF forms is one of the jobs Claude can do with file creation, the feature that lets Claude create and edit documents, spreadsheets, presentations and PDFs directly. Claude fills in a PDF form with a user's information, provided the user gives it context on how to answer.

Tomasz shares the form and supplies that context, for example: "Fill in this application. My business is Kiln & Clay, I sell handmade mugs and bowls, and I want a corner stall if the form offers one." Claude completes the form and returns it, and he clicks Download to get the finished file.